**Finding the metadata when the issuer ends in `/tenant1`**

An issuer such as `https://auth.example.com/tenant1` includes a path, and that affects which metadata address you configure in a Model Context Protocol (MCP) server that validates OAuth tokens (protocol version 2026-07-28). If `/tenant1` comes last, as in `https://auth.example.com/.well-known/oauth-authorization-server/tenant1`, you are looking at the RFC 8414 URL. If `/tenant1` comes directly after the host, as in `https://auth.example.com/tenant1/.well-known/openid-configuration`, it is the form that OpenID Connect usually uses. In the TypeScript and Python MCP authorization examples, the chosen address is the value of `METADATA_URL`.